Rafael, a backend developer, has locked down his assistant's shell with a strict setting. He sometimes types a command himself at the `!` prompt and assumes that the same restriction covers what he types.

That assumption does not hold in Claude Code 2.1.260. The release changed commands typed at the `!` bash-mode prompt so that they run outside the sandbox, even when strict sandbox mode is on. Strict sandbox mode is this setting:

```
sandbox.allowUnsandboxedCommands: false
```

The Claude Code changelog compares the behavior to typing into one's own terminal. Rafael should therefore give a command entered after `!` the same care as one typed in his regular shell, because strict sandbox mode does not contain it.